**Finding evidence submissions for an organization's verification in the Compliance API**

When evidence is submitted for an organization's verification, Anthropic's Compliance API adds an activity that `GET /v1/compliance/activities` can return. Two string fields tie the submission to its verification: `verification_id` holds the verification's tagged ID, and `verification_type` states which type of verification the evidence was for. An `actor` field is present as well. The object is named `VerificationEvidenceSubmitted`, and its `type` defaults to `verification_evidence_submitted`.